**Checking locally whether Claude will keep an image's dimensions**

For a 1000x700 image and limits of 1568 px and 1568 visual tokens (Claude API models other than Claude 4.7 and later), the check rounds the sides up to 1008 and 700, finds both within the edge limit, and counts 36 × 25 = 900 tokens.

```python
import math

w, h, max_edge, max_tokens = 1000, 700, 1568, 1568
ok = (math.ceil(w / 28) * 28 <= max_edge and math.ceil(h / 28) * 28 <= max_edge
      and math.ceil(w / 28) * math.ceil(h / 28) <= max_tokens)  # True
```

The size reported is 1000x700, unpadded and unchanged. In Python, this expression is the fit check of the helper `resized_size(width, height, max_edge, max_tokens)`.